A user says how many dollars and how much time may go into testing latency changes for a Claude API workload. That settles what the experiments may consume, but it leaves open how much each task may cost under the setup that gets chosen. The second question matters because a measured search considers paid levers, meaning changes that add cost. So the search treats these as separate decisions, called the budget for measuring and the cost limit per task.